**Quick check: the tag tools in the Spacefast plugin for Claude work only on individual Spaces, not on whole teams, right?**

Not so. The Spacefast plugin has tag tools at both levels, and they come in matching pairs, one named for a Space and one named for a team:

- `applySpaceTagConfig` and `applyTeamTagConfig`
- `approveSpaceTagRevision` and `approveTeamTagRevision`
- `abandonSpaceTagRevision` and `abandonTeamTagRevision`

The names differ only in the word `Space` or `Team`. Judging by those names, the first pair applies a tag configuration, the second approves a tag revision, and the third abandons one. Each of the three therefore has a team-level counterpart in Spacefast's tool list in the Claude marketplace.